**Two buttons, one outcome: start with the browser**

A browser that's still logged in to your product can make **Continue with Claude** and **Use a different login** indistinguishable in Claude's beta connector sign-up dialog box, as your server might jump to its permission screen either way. Logging out and trying again settles that. The next suspect is an authorization URL that already carries a hint value of your own, which keeps Claude from adding `idp_hint=claude`; report this to Anthropic support. Last comes a server that never reads the parameter, so review how your code handles `idp_hint`.